# Troubleshooting: a Claude Code term from a blog post is hard to find in the docs

**Symptom.** A blog post or community thread about Claude Code mentions "headless mode", a "web session" or "extra usage", and you want to find the matching topic in the Claude Code docs.

**Cause.** Several Claude Code terms were deprecated or renamed. Headless mode, web session, custom commands, slash commands, routines, extra usage and the `Task` tool all survive in older docs, blog posts and community content. The current names are the ones to use when searching the Claude Code docs.

**Fix.** Translate the term before you search.

* If the post says "headless mode", search for *non-interactive mode*. Only the name changed. The flag is still `-p`, and the behavior is the same.
* If the post says "web session", search for *cloud session*. A cloud session starts from a fresh clone of your repository and doesn't read `~/.claude/` on your machine.
* If the post says "extra usage", search for *usage credits*. The command is `/usage-credits`.

**A case that needs more care.** "Claude Code on the web" is still a current term, but its meaning has narrowed. Older material used it as the name for any cloud session. It now names only the browser surface at claude.ai/code, where a surface is a place from which you access Claude Code. When an older article says "Claude Code on the web", check which meaning the author had in mind. If the subject is the session that runs in the cloud, look up *cloud session*. If the subject is the browser interface at claude.ai/code, the phrase is still correct.